Azure's form of the linked cloud account is the subscription. An organization proves to Anthropic that it administers an Azure subscription, and Anthropic programs that the organization is approved for can then apply there. The coverage is narrow: Claude in Microsoft Foundry is the one platform that a subscription link reaches. A vendor whose own customers use Claude through its product on Claude in Microsoft Foundry takes a different route. That vendor leaves the subscription unlinked, and its Anthropic account team links the vendor's Foundry organization.